**Helping Anthropic improve Claude's safety systems**

A Claude user might believe that a safety filter blocked an acceptable prompt, or might find the explanation of a safety measure unclear. Observations like these matter, because Anthropic's safety features can make mistakes and user input plays a key role in making them better. Anthropic wants to hear about both the measures and the way it explains them, and it invites users to send that feedback by email.